How does Claude get to see what is inside `primes.py` after asking for it with the text editor tool's `view` command? The application extracts the path from the request, reads the file (or lists the contents, if the path is a directory such as `src/`) and carries the Messages API conversation forward by one turn. That turn is a new `user` message, and the output travels inside it as a `tool_result` content block.